The skill google-docs-brief-builder belongs to Google Docs Skills - Automations.app, a Claude marketplace plugin made by Automations.app. It takes rough notes as its input and, according to the plugin's listing, turns them into a project brief in Google Docs. Four elements are named for the resulting brief: testable outcomes, boundaries, owners and open decisions.